A €120M fine against X (December 2025), a formal Snapchat investigation (March 2026) and preliminary findings on TikTok and adult platforms (April 2026) are the evidence given for rising EU platform enforcement in Anthropic's claude-for-legal product-legal plugin. For a product serving EU users, the stated consequence is that these obligations are under active enforcement. The law in question is the DSA, and the entry appears in the plugin's Product Legal Currency Watch, current as of May 2026.